A technical writer named Hana keeps one Claude Code skill for her house style and another for formatting API references. She wanted both applied to the same request, so she typed their slash commands one after the other at the start of her prompt. On her older installation, only the first one loaded.

Claude Code 2.1.199 changed this. A stacked slash-skill invocation, meaning several skill commands placed in a row at the front of a prompt, now loads all the leading skills, where earlier versions loaded just the first. The changelog illustrates the pattern like this:

```
/skill-a /skill-b do XYZ
```

Here both `/skill-a` and `/skill-b` load, followed by the request `do XYZ`. The limit is 5 leading skills. Hana's two skills fit well under it, so on 2.1.199 or later her stacked prompt loads both.